**`request_too_large` and the numeric upload limits**

`request_too_large` is the error type returned with `413`, not `400`, when a plugin or version upload to the Claude Enterprise Plugins API has a request body above 200 MB. The other limits on an upload are:

| Item | Limit |
| --- | --- |
| Uncompressed files, total | 200 MB |
| Files | 5,000 (Anthropic can raise this) |
| Path depth | 12 levels, including the file name and a wrapping top-level folder |
| Path length | 472 characters, including a wrapping top-level folder |
| File name | 255 characters |